Now and then, a used-car listing assistant prints something that looks like a search command in the chat, and no results follow. The turn ended normally, and the tool's log has no entry. Later replies in that conversation go wrong too.

The assistant runs Claude Opus 5 with thinking disabled. In that mode, the model occasionally writes a tool call into its user-facing text instead of emitting a structured `tool_use` block, the form in which a call actually gets run. The turn completes normally, and the call never executes. In an agentic loop the leaked text remains in the conversation history, which explains why subsequent turns are affected. Tool-heavy workloads such as search see this most often.

The primary fix is to keep thinking enabled on Claude Opus 5 and manage token cost with a lower effort level.